**Environment checklist for an agent that bills one customer**

Any other credential left in an agent's sandbox can win over the customer's configuration profile, so clear them all. In Linked billing, which is part of the Claude Platform OAuth beta, the ones to look for include the `ANTHROPIC_API_KEY` and `ANTHROPIC_AUTH_TOKEN` environment variables, along with two from Claude Code: the `apiKeyHelper` setting and the `CLAUDE_CODE_OAUTH_TOKEN` environment variable. The client also has to be told where the profile is and which one to use. The path of the configuration directory goes in `ANTHROPIC_CONFIG_DIR`, and the value `customer` goes in `ANTHROPIC_PROFILE`.